The same Agent Skill, a bundle of instructions and scripts for Claude, can have complete network access under one configuration, partial access under another and no access under a third. User or admin settings produce the difference. Among the three product surfaces for Skills, the Claude API has no network access and Claude Code has full access, while this settings-dependent behavior belongs to claude.ai.